**The command works on a laptop but not on the old build server**

Aisha maintains a manufacturer's automation server. This command, which fetches the Claude Desktop configuration from the Admin API, runs fine on her laptop, but the server's curl doesn't accept one of the options:

```bash
curl -sS --fail-with-body https://api.anthropic.com/v1/organizations/desktop_config \
  -H "x-api-key: $ANTHROPIC_ADMIN_KEY" \
  -H "anthropic-version: 2023-06-01" \
  -o desktop-config.json.tmp \
  && mv desktop-config.json.tmp desktop-config.json
```

The option in question is `--fail-with-body`, which needs curl 7.76 or later. On an older curl, Aisha can replace it with `--fail`. The trade-off is that `--fail` discards the error message, so a failed request no longer leaves the API's explanation in `desktop-config.json.tmp`. Running curl 7.76 or later keeps that message available.

The command also takes the Admin API key from the `ANTHROPIC_ADMIN_KEY` environment variable, so that variable has to be set on the server as well as on her laptop.